**Finding existing Managed Agents sessions**

An application that needs to see which Managed Agents sessions exist, or to pick out a subset such as the running ones or those created with one agent, sends a `GET` request to `/v1/sessions` on the Claude API. This beta endpoint is named List Sessions. No query parameter is mandatory, so a request can carry no filters at all, and the sessions come back one page at a time.